A postdoc has just logged in to a new workstation and needs the workflow program that his RNA analysis depends on. He would like to do it from the terminal in a few commands.

The installation guide of the nextflow-development skill, part of Anthropic's bio-research plugin, installs Nextflow in three steps:

```bash
curl -s https://get.nextflow.io | bash
mv nextflow ~/bin/
export PATH="$HOME/bin:$PATH"
```

The first line fetches the installer from get.nextflow.io and pipes it to bash, which produces a `nextflow` binary. The second moves that binary into the `bin` folder of his home directory. The third adds that folder to the path, the list of places where the shell looks for commands, so that typing `nextflow` finds the program. The guide then has him confirm the result with `nextflow -version`.